**Is turning off `bash` enough?**

*I disabled `bash` on my agent so it can't touch the local files of a `read_only` memory store. Done? Self-hosted Claude Managed Agents, and the agent has a few custom tools.*

Only halfway. Keeping the sandbox copy unchanged takes two restrictions together. Disabling `bash` for that agent is the first. The second is giving it no custom tool or MCP server that writes to the sandbox's filesystem, so review the custom tools you serve from the sandbox and drop any that write files.

`access: "read_only"` makes the `write` and `edit` tools refuse changes and stops the worker (your sync process) from uploading, but other writers aren't blocked locally. Don't substitute a read-only volume at the store's path, because the worker fails the work item if anything already exists there. The feature is in beta.